Three choices shape a listing of federation rules in Terraform: whether archived rules appear, which federation issuer the rules must reference, and how many items to fetch at most. Archived resources are left out unless the Boolean `include_archived` is turned on, since its default is false. The issuer filter is the String `issuer_id`. The cap is the Number `max_items`, where 0 or no value means every item comes back. None of these arguments is required by `anthropic_federation_rules`, the Anthropic Terraform provider data source that defines them.